"Invited from outside your organization" is the list in a Claude artifact's Share menu where the people you've invited by email (a beta feature) appear. Pending invitations in the list show when they expire. You can use it to change a person's access or to remove them. A removal is immediate: the person loses access to the artifact right away.